**Filing a bug about Claude apps gateway itself. What do I attach, and where's the version number?**

Include four things: the gateway's stderr for the relevant time window, your `gateway.yaml` configuration file with secrets redacted, the gateway version, and a description of what changed recently. The version shows up in two places. It's on the landing page at `/`, and it's in the `x-cc-gateway-version` response header on `/managed/settings`. Read the stderr output before you share it. It includes the audit event stream, and the audit log records developer identities, so review and redact it before posting to a public issue.